An operations engineer logged into an older build machine, typed `claude`, and got one terse line with no advice attached:

```text
ENOSPC: no space left on device, mkdir '/tmp/claude-501'
```

The machine ran a Claude Code version earlier than v2.1.309. Before that version, when the temp volume was full or the user's disk quota was used up, Claude Code printed only the operating system's error text. The path in the line is the private `claude-<uid>` temp directory that Claude Code creates at startup on macOS and Linux.

The same fixes apply as for the newer, more descriptive message. The engineer can free space on the volume holding `/tmp`, delete his own unneeded files there if the quota is the problem, or set the `CLAUDE_CODE_TMPDIR` environment variable to a directory he controls on another volume and launch again.